**Troubleshooting: Claude usage has stopped on a self-serve Enterprise plan**

**Symptom.** People across a self-serve Claude Enterprise organization can no longer use Claude or Claude Code, although their seats are paid for.

**Likely cause.** The organization's credits have run out. Self-serve Enterprise plans purchase usage upfront in the form of credits, and the balance draws down as the team uses Claude and Claude Code. Credits are not divided per person. The whole organization shares them, and any team member can draw from the same pool, so an empty pool halts usage until more credits are bought.

**Who can fix it.** The purchase has to come from one of these:
- an Owner
- a Primary Owner
- a custom role whose Billing permission is set to "Can manage"

A member without one of these roles should pass the problem to someone who has one.

**Fix.** Open Organization settings > Usage and purchase additional credits. After setup, that page accepts credit purchases at any time, so the balance can also be topped up before it is exhausted.

**If you want to pay a different way.** Payment methods are managed on a separate page, Organization settings > Billing. Self-serve Enterprise organizations can pay by credit card, debit card or ACH bank transfer, and the same three roles can switch among these methods whenever they need to.

**When this entry does not apply.** Sales-assisted Enterprise plans and plans purchased through AWS Marketplace do not run on prepaid credits. Their usage is billed monthly in arrears.